**My Claude plugin uses connectors that I'm signed in to. When I share it, will my teammates be using my logins?**

They won't. Sharing a plugin with people in your Team or Enterprise organization does not pass along your connector sign-ins. Every recipient adds or connects the plugin's connectors with their own account. So when you share a plugin that bundles connectors, expect each teammate to do that connection step personally rather than relying on the sign-ins you set up.